**Canvas API for self video**

The Canvas API in the Zoom Video SDK for Windows, which renders video directly into a window handle, is one way to show your own camera. The code walks from the SDK object to the session with `getSessionInfo()`, to your own user with `getMyself()`, and to your canvas with `GetVideoCanvas()`. It then subscribes the window with an aspect option and a resolution, as in the Zoom plugin's Windows Video SDK skill:

```cpp
IZoomVideoSDKSession* session = sdk->getSessionInfo();
IZoomVideoSDKUser* myself = session->getMyself();
IZoomVideoSDKCanvas* canvas = myself->GetVideoCanvas();
canvas->subscribeWithView(selfVideoHwnd, aspect, resolution);
```